**What decides a signed-in caller's level of access?**

Access for a token holder on a self-hosted Claude Managed Agents server follows from the groups that the identity provider put in the token. Those groups resolve to one of three built-in roles, named `admin`, `developer`, and `user`. A team lead whose groups match both a `developer` mapping and an `admin` mapping ends up as `admin`, because the highest match wins. A script that still sends the shared server API key after single sign-on is enabled continues to work and is treated like an administrator.